**Q: Once my site is live, does the Wix connector for Claude do anything for day-to-day business? I run a small shop that also takes bookings, and I'm new to all this.**

According to its Claude marketplace listing, yes. The Wix connector is described as letting you run your business from the same place where you built or published the site, "all just by asking the chat." The listing names these tasks:

- selling products and taking payments
- scheduling appointments
- managing events
- keeping track of your customers
- updating your content and forms

For a shop that takes bookings, the first two items match directly: product sales with payments on one side and appointment scheduling on the other.